**`memory` adds Read, Write and Edit to a Claude Code subagent**

Setting `memory` in a Claude Code subagent's frontmatter does more than create a persistent directory. When memory is enabled, Claude Code adds the Read, Write and Edit tools to the subagent, and they are not confined to the memory directory: they work on paths outside it too. Listing a tool in `disallowedTools` removes it.

```yaml
---
name: code-reviewer
description: Reviews code for quality and best practices
memory: project
disallowedTools: Edit
---
```